Stage 2 of the doc-coauthoring skill, a collaborative writing workflow for Claude in Anthropic's anthropics/skills repository, puts every document section through six steps in a fixed order. Step 1 is Clarifying Questions, Step 2 is Brainstorming, Step 3 is Curation, Step 4 is Gap Check, Step 5 is Drafting and Step 6 is Iterative Refinement. The stage itself is titled "Refinement & Structure".